**Responsibilities you accept when you write your own agent loop**

Choosing the Claude Messages API for an agent means choosing direct model prompting access. That is the right fit for custom agent loops and fine-grained control. The alternative, Claude Managed Agents, is a pre-built, configurable agent harness running in managed infrastructure, and it is best for long-running tasks and asynchronous work. A team that takes the Messages API route has three jobs to assign.

**Job one: return Claude's output intact.** Each time the loop continues, it adds the `content` of the previous response to `messages` as an `assistant` message. That content may include `thinking` and `tool_use` blocks. A cleanup step that keeps only the visible text is a bug, since during tool use these blocks have to be returned exactly as they arrived.

**Job two: own the transcript.** Message threads, in beta, can reduce what the loop sends: the API keeps the conversation, and later requests carry just the new messages. They don't reduce what the loop stores. A thread is best-effort and short-lived, so the application continues to hold the entire conversation itself.

**Job three: notice a refusal and learn its cause.** The loop inspects `stop_reason` on every response. A value of `"refusal"` comes with a `stop_details` object naming the policy category that triggered it. All models include this object on refusals, so a loop that runs on `claude-opus-5-6` today and on `claude-sonnet-5-6` next month reads the cause from the same place.